**Retries with no reply: a latency problem in Python**

Repeated attempts that each end without a response can come from a mismatch in timing. When a non-streaming Claude API request is expected to take longer than the client is allowed to wait, the Anthropic Python SDK closes the connection and tries again, never having received the reply. The value to compare against the request's expected latency is the SDK's `timeout` setting.